**What an MCP resource notification tells the client**

To see which resource changed, a Model Context Protocol (MCP) client reads the `uri` field in the `params` of a `notifications/resources/updated` message. In this example from specification version 2026-07-28, the changed resource is `file:///project/src/main.rs`:

```json
{"jsonrpc": "2.0", "method": "notifications/resources/updated", "params": {"_meta": {"io.modelcontextprotocol/subscriptionId": 4}, "uri": "file:///project/src/main.rs"}}
```

The value `4` is the identifier used to correlate the message with a subscription. Both this notification and `notifications/resources/list_changed` place that identifier inside `params._meta`, under the key `io.modelcontextprotocol/subscriptionId`.